In "Mapping Your Teaching Context", an exercise from Claude Academy's course on teaching AI Fluency, the educator opens by telling the AI assistant that they are preparing to teach the AI Fluency Framework. They then share their teaching situation and course details, and describe the students' backgrounds, typical experience with AI and motivations for learning, while protecting personal data. They also discuss constraints such as limited class time, technology access or institutional policies.